**Get Skill across four platforms**

Get Skill, the operation that retrieves one skill by ID, has example requests for four platforms, each with its own authentication. The Claude API at `api.anthropic.com` uses an API key as a Bearer token. Claude Platform on AWS uses AWS SigV4 signing. Google Cloud (Anthropic managed) uses a Bearer access token from gcloud application-default credentials. Microsoft Foundry uses an `api-key` header.